The P&L (profit-and-loss) narrative example in the month-end-prep skill of Anthropic's Small Business plugin says that margin compression, meaning a drop in gross margin, should be explained in concrete dollars and not just percentages. Its sample narrative does three things with the dip. It names the cause, a new supplier's higher beeswax cost. It estimates the impact at roughly USD 200/month at current volume. It then suggests talking to the supplier or comparing prices before the next order.